**`parentSettingsBehavior` as the fix for a failed SSH policy check**

`parentSettingsBehavior` is a key in Claude Code managed settings. Set to `"merge"` in an SSH host's managed settings, it fixes a host that fails the policy check in Claude Desktop 3.6556.1 or later, the test of which permission rules Claude Code applies there. Without it, those managed settings replace the organization's policy.

```json
{ "parentSettingsBehavior": "merge" }
```

`"merge"` applies to every application that starts Claude Code under those settings. Where a `policyHelper` supplies the settings, add the missing limits to the helper's output instead. After the check passes, a session that still displays the warning adds "Your organization's policy applies on `<host>` again."